Gwen, a program manager, approved her Claude login in the browser and switched back to her Word report, unsure whether anything more was needed. She saw no place to type a question yet.

With the Claude for Microsoft 365 add-in in Claude for Government, which is in early access, the pane confirms success by showing **You're signed in** when the user returns from the browser. Gwen selects **Continue** to open Claude. Because this is her first sign-in, the pane then presents a short welcome and a notice she has to acknowledge; the chat box appears only after that. Once it does, she can ask Claude about the report she has open.